**I'm filling out Claude Tag's "Connect a Google Cloud identity" dialog. For the provider field I was going to paste the path with our project ID in it, like `projects/my-project/...`. Is that right?**

No. The **Workload identity provider** field needs the project number, not the project ID. You can find the number on the project's dashboard in the Google Cloud console. Enter `//iam.googleapis.com/` followed by the provider's full name as Google reports it:

```text
//iam.googleapis.com/projects/123456789/locations/global/workloadIdentityPools/claude/providers/agents
```

In this example, `123456789` is the project number, `claude` is the pool ID, and `agents` is the provider ID. Check the string carefully before you connect, because Claude Tag stores the value exactly as you type it and uses it as the audience of the identity token.